**Q: Can I reuse my `BetaManagedAgentsMcpOAuthCreateParams` builder code when changing the tokens on an existing vault credential? Java, Claude Managed Agents.**

Updates have their own classes, so write a second builder chain. For an MCP OAuth credential in a vault (where Managed Agents, a beta API, keeps MCP server credentials), the Anthropic Java SDK uses `BetaManagedAgentsMcpOAuthUpdateParams` for the new access token and expiry. Nested inside it, `BetaManagedAgentsMcpOAuthRefreshUpdateParams` carries the new refresh token, taking the place of the `BetaManagedAgentsMcpOAuthRefreshParams` used at creation.

```java
var newAuth = BetaManagedAgentsMcpOAuthUpdateParams.builder()
    .accessToken("xoxp-new-...")
    .expiresAt(OffsetDateTime.parse("2026-05-15T00:00:00Z"))
    .refresh(BetaManagedAgentsMcpOAuthRefreshUpdateParams.builder()
        .refreshToken("xoxe-1-new-...")
        .build())
    .build();
```

Hand `newAuth` to `.auth(...)` on `CredentialUpdateParams`, then send that with `client.beta().vaults().credentials().update(...)`.